Staff at a translation agency can't find the glossary server in claude.ai, although the engineer's containers are connected. Nobody has registered the server there yet.

A server behind an MCP tunnel in Claude Enterprise is added as a custom connector by an Owner (Owner or Primary Owner). The engineer supplies the connector URL, such as `https://docs.abc123.tunnel.anthropic.com/mcp`, the authentication settings to choose and any OAuth client ID. The Owner then does the following:

1. Go to **Organization settings > Connectors**, click **Add** or **Add connector**, and select the custom connector option. If asked for a type, select **Web**.
2. Enter the URL, check or enter the name, and choose the authentication settings.
3. Leave **Tunnel OAuth configuration** off and click **Add**.

Other steps replace these in some cases when the OAuth authorization server is inside your network or its source-IP allowlist blocks Anthropic, so check that first.